**Unpause Deployment (Claude API, beta)**

Unpause Deployment is a beta endpoint of the Claude API for Managed Agents. It unpauses a deployment, which is a configured instance of an agent set up to run autonomously. The method is POST, and the deployment's identifier goes in the path:

```
POST /v1/deployments/{deployment_id}/unpause
```

A successful call answers with the deployment itself, as a `BetaManagedAgentsDeployment` object. Anthropic's example requests to this endpoint carry the beta header `anthropic-beta: managed-agents-2026-04-01`.